A diagnostic report containing a `verdict` line, with no `no_verdict` line, tells a Claude Desktop on 3P administrator that Microsoft Foundry is reviewing Auto mode actions for the model under test. Every selectable model needs this result before February 16, 2027, when the built-in safety check ends. Changing **Server-side Auto mode checks** does nothing with this provider, and the gateway to inspect, if any, is the proxy configured through a base URL key. The report comes from testing Auto mode checks on one device, beginning with a Code session started in Auto mode.